Zoom JWT apps are deprecated, according to the authentication guide in the REST API skill of the partner-built Zoom plugin in Anthropic's knowledge-work-plugins repository. The guide lists JWT as a method for legacy integrations and says to migrate such apps to Server-to-Server OAuth. That method is the one it recommends for backend services that need no user interaction, and its access tokens last 1 hour.